**Q: I remember fallback credit as Fable-only. Still true, or are Opus, Sonnet and Mythos covered?**

Fable is one of four model families it supports. Fallback credit, the Messages API beta (`fallback-credit-2026-07-01`) that avoids paying to cache a conversation twice when a refusal is retried on another model, supports ten models:

- **Fable:** `claude-fable-5`, `claude-fable-5-1`, `claude-fable-5-2`
- **Mythos:** `claude-mythos-5-1`, `claude-mythos-5-2`
- **Opus:** `claude-opus-5`, `claude-opus-5-5`, `claude-opus-5-6`
- **Sonnet:** `claude-sonnet-5-5`, `claude-sonnet-5-6`

Match the exact model ID against this list instead of relying on the family name. Separately, the retry that redeems the token has to go to a permitted fallback model, within 5 minutes, with the beta on both requests.